Two conditions have to hold together before output can go past 128K tokens on the legacy model Claude Opus 5. First, the work is submitted through the Message Batches API, because 128K is the synchronous Messages API limit. Second, the request carries a beta header. With both in place, the ceiling rises to as much as 300K tokens. The header that unlocks this beta limit is named `output-300k-2026-03-24`.